**An external system logs a request after the agent was paused**

A late entry in a tool's log doesn't contradict a pause on a self-hosted Claude Managed Agents server. It may be an MCP or custom tool call sent earlier that completed despite its interrupted label, or a retried MCP tool listing. It may be a web search or fetch, which can run with no trace in the session history. Your own application may even have started a custom tool call at `paused`. Shut that application down, and rely on each tool's own records.